**Q: What range of finance work does Anthropic say Claude covers in Microsoft Foundry?**

According to Anthropic's Claude in Microsoft Foundry page, Claude can handle everything from entry-level financial analysis to advanced predictive modeling. The page also names three kinds of material that Claude connects insights across: regulatory filings, market reports and internal data. The claim therefore covers a span of difficulty, from basic to advanced, as well as the linking of insights across several types of information. Financial analysis is one of the four use cases that Anthropic presents on the page; the other three are coding, customer support and productivity.